**Once my Flutter app calls `leaveSession` on the Zoom Video SDK, I'm finished with the lifecycle, right?**

Not quite, because one action remains. The Zoom plugin, a partner-built Claude plugin in Anthropic's knowledge-work-plugins repository on GitHub, ends its recommended Flutter Video SDK workflow with leaving the session and then running cleanup. The two together form the sixth and final step, which comes after the app has used the media helpers and handled `EventType` callbacks. The order at the end of the plugin's sequence is:

```text
-> leaveSession
-> cleanup
```